A computer science lecturer was updating a course and wondered which jobs companies actually give to AI programming assistants. Was it mostly autocomplete, or something larger?

The 2026 State of AI Agents Report from Anthropic lists the uses. The most common, at 42% of organizations, was having coding agents lead development, with humans in the loop to review code and set strategy. Close behind, 40% used them to build complete features with limited human review. Guiding critical architecture decisions drew 35%, as did writing boilerplate code and suggesting code snippets. Writing small code snippets and getting code suggestions came last, at 32%. In this survey the bigger roles, leading development and building whole features, were reported more often than snippet-level help.